# Questions and answers on writing a check with the k12-check-for-understanding skill

`k12-check-for-understanding` is a skill in Anthropic's `anthropics/k12-teacher-skills` repository. For a math standard, it produces a student handout and a separate teacher guide.

**Can the teacher guide reword an item?**
No. The skill directs Claude to keep each prompt identical in both files, and the guide copies the handout's item-number, prompt, figure and choices markup verbatim.

**What if the answer depends on something visible only in the figure?**
The prompt then names that property.

**How is the guide's Learning goal written?**
It takes two sentences, each holding one thought, under about 30 words. One states what a student who has this can do, in the form "Students can …" and limited to the confirmed focus of the check. The other explains how that appears in these particular items. Writing "students understand [standard]" is not allowed.

**What does acceptable phrasing in the guide sound like?**
The skill's model of a teacher's note is "Students can locate a non-unit fraction on a number line by counting the total number of equal parts (denominator)…". Its counterexample, "Reveal whether a student can coordinate both parts of locating…", talks about how the check is designed.

**How does the guide explain a wrong answer?**
Each distractor, or incorrect choice, has a row in the item's interpretation table. The row opens with an observable account of what the student did and then assigns one of two labels. A prerequisite gap identifies prior-grade content that is not yet secure, and its next step cites the specific prior standard code and the sub-skill to revisit. An on-grade confusion identifies the part of this standard's demand that is at issue.

**May an on-grade confusion share its next step with another row?**
It may not. The sub-skill or representation suggested for that row has to be distinct from every other row in the table.